Mixing inference locations inside one bulk job is possible with Claude. Picture 200 summarization requests to Claude Sonnet 5.6, of which 50 should run only in the US and 150 can be routed globally. All 200 fit in the same batch, because the geography is specified request by request. The Claude Batch API supports this through the `inference_geo` parameter, with `"us"` or `"global"` given on each request.